**Blackbaud connector setup for organization owners in Claude**

The Blackbaud connector, which links Claude to Raiser's Edge NXT fundraising data, is set up for a team by an organization owner in Claude. The owner's steps are:

1. Open the connectors directory.
2. Search for Blackbaud and open its page.
3. Select "Connect for your team" or "Add for your team".
4. Follow any prompts to finish.